**Can we add our product names to the model's word list?**

Rashid, a platform administrator at a manufacturing firm, has an idea for trimming Claude usage: register the company's long part names as single units, or swap in a different text splitter that packs more into each chunk.

A trained language model doesn't allow either change. Text reaches it as tokens, chunks of text with numerical IDs, and the tokenizer's vocabulary (the set of IDs it can produce) is baked into the model. It cannot be changed after training.

This is what people mean when they say a model is "locked to a tokenizer". The model only ever learned what a token ID means, for instance token 4062, and not what the word "quick" means. Its knowledge is tied to those IDs, so Rashid has to plan around the tokenizer a given model was trained with.